# The Managed Agents MCP Server Quickstart (TypeScript): What It Contains

The anthropics/claude-quickstarts repository on GitHub includes a project in `managed-agents/mcp-server-typescript` titled "MCP server (TypeScript) × Claude Managed Agents". It is a server for MCP, the Model Context Protocol, and it exposes the session primitives of Claude Managed Agents as tools. Its README describes it as a thin wrapper around the Managed Agents Sessions API, which lets Claude Desktop, Claude Code or claude.ai start and chat with agents that already exist in a workspace.

## One tool set, two entrypoints

The tools are defined once and served in two ways. `src/server.ts` communicates over stdio and serves Claude Desktop and Claude Code. `src/server-http.ts` uses Streamable HTTP and serves a claude.ai custom connector. The README counts nine tools: eight map 1:1 to Managed Agents endpoints, and the ninth, `wait_for_idle`, is the shim from SSE to request/response.

## What the project creates

The quickstart creates no agents of its own, and for that reason it has no `agents/` directory. It does need one environment. That environment is created a single time from `environment.yaml`, and the command for doing so appears both in that file and in `README.md`.

## What the project withholds

Some capabilities are left out of the tool set on purpose. Destructive operations and secrets are deliberately not exposed, and a table in the project's `skill.md` file records what is excluded.